A chat citation should carry the channel name, an email citation the subject line and sender, and a cloud storage citation the document title; the placeholders for these connected tools are ~~chat, ~~email and ~~cloud storage. Every citation names its source type and gives a specific location, such as a channel, folder or thread, plus a date or relative time. Authors appear when relevant and titles when available. Claude receives these attribution rules from the knowledge-synthesis skill in Anthropic's enterprise-search plugin.